Adobe's merchandising platform team is one of the production users of Claude Code auto mode that Anthropic named in its August 7, 2026 article on the feature. The team is responsible for keeping pricing and promotional pages on Adobe.com accurate and current across 90+ countries and 30+ languages. According to Anthropic, it built an agentic loop to build and verify those pages and ran the loop in auto mode, the permission mode in which a classifier checks each tool call in place of approval prompts. Engineers receive finished pull requests (PRs) for review.